# Tool permission policies in the `anthropic_beta_agents` data source

The Anthropic Terraform provider, a public beta that manages an Anthropic organization and its Claude Managed Agents resources as code, includes a data source named `anthropic_beta_agents`. It returns a read-only list called `items`, and each item describes an agent together with its `tools`. Many tool settings under `tools` share one building block, the `permission_policy`, which is the permission policy for tool execution.

A `permission_policy` has three read-only nested attributes: `always_allow`, `always_ask` and `auto`. The same three appear in the `write` tool's configuration, in the `default_config` of `agent_toolset_20260401`, in custom tools and in the configs of MCP toolsets.

Inside `agent_toolset_20260401`, the `write` tool has its own configuration at `items.tools.agent_toolset_20260401.configs.write`. It exposes two read-only attributes: the Boolean `enabled` and the `permission_policy`. The toolset's `default_config`, at `items.tools.agent_toolset_20260401.default_config`, carries the same pair, so it also reports `enabled` as a Boolean and a `permission_policy`.

MCP toolsets add one field to the pattern. Every entry in the list `items.tools.mcp_toolset.configs` has `enabled` and `permission_policy`, and it also has a String `name`. All three are read-only.

The policy paths for these three places are:

```text
items.tools.agent_toolset_20260401.configs.write.permission_policy
items.tools.agent_toolset_20260401.default_config.permission_policy
items.tools.mcp_toolset.configs.permission_policy
```

Each of these paths leads to `always_allow`, `always_ask` and `auto`.